`<COMPARTMENT_UUID>` appears in the sample AWS KMS key policy for customer-managed encryption keys (CMEK) on Claude Platform on AWS, and it stands for the workspace's compartment ID:

```json
"kms:EncryptionContext:anthropic:compartment_uuid": ["<COMPARTMENT_UUID>"]
```

You can get the value in two ways. The Get Workspace endpoint returns it as `compartment_id`. In the Claude Console, open the Data retention page, choose the workspace from the dropdown at the top, and copy **Compartment ID** under **Encryption key**.